Diego works inside tmux all day. After opening one of his background Claude Code sessions, he enters tmux copy mode to scroll back through Claude's earlier output and finds only what is currently on screen. His `tui` setting doesn't seem to apply either.

This is expected behavior. When you attach to a background session, for example from agent view (`claude agents`, a research preview), it always renders in fullscreen mode regardless of the `tui` setting. The reason is that a background session has no terminal scrollback to append to. The terminal's native scroll and tmux copy mode therefore show only the current viewport, as they do with any fullscreen application.

To look back through the conversation, Diego scrolls with `PgUp`, `PgDn` or the mouse wheel, and presses `Ctrl+O` for transcript mode.